**Q: Am I right that listing a shell in an OpenShell network rule effectively covers anything the agent launches from it?**

Yes. An NVIDIA OpenShell network rule covers the programs it lists and every program they start. For that reason the `openshell-policy` quickstart in anthropics/claude-quickstarts says never to list a shell or an interpreter in a ceiling, the signed limit on an agent's network access, unless the task is that program.

The location of the binary matters too. List only binaries under read-only paths, and never ones under `/workspace` or `/tmp`, because a binary in those directories is whatever the agent puts there.